Character detail in a Claude system prompt, meaning information about personality, background and specific traits or quirks, has two purposes. First, it helps the model emulate the character's traits better. Second, it helps the model generalize those traits. Both benefits are the reason developers of role-based applications on Claude Platform are advised to describe a character fully when setting it up, as part of keeping Claude in character.